**Describing a failure in MCP**

To report a failure under Model Context Protocol (MCP) version 2026-07-28, the sender has to supply two things: a number for the type of error, in `code`, and a brief description, in `message`. The description SHOULD stay within one concise sentence. Anything more, for instance nested errors or detailed error information, can go into `data`, which is optional and whose value the sender defines. Together these three members form the `Error` interface.